**Lab exercise: a stock lookup that keeps Claude's reasoning intact**

This exercise uses the Anthropic Python SDK and Claude Sonnet 5.6 (`claude-sonnet-5-6`) on the Claude API. The goal is one complete tool round trip with adaptive thinking, the mode in which Claude determines when and how much to think. Thinking is useful here because it lets Claude reason through picking a tool and through handling the result.

One rule governs the second request: during tool use, the `thinking` blocks of the last assistant message must go back to the API. Resending the whole `content` array unchanged satisfies it.

```python
import anthropic

client = anthropic.Anthropic()

stock_tool = {
    "name": "check_stock",
    "description": "Return the number of units in stock for a product.",
    "input_schema": {
        "type": "object",
        "properties": {"product": {"type": "string", "description": "The product name."}},
        "required": ["product"],
    },
}
question = {"role": "user", "content": "How many desk lamps are left?"}

response = client.messages.create(
    model="claude-sonnet-5-6",
    max_tokens=16000,
    thinking={"type": "adaptive", "display": "summarized"},
    tools=[stock_tool],
    messages=[question],
)

tool_results = [
    {"type": "tool_result", "tool_use_id": block.id, "content": "42 units in stock"}
    for block in response.content
    if block.type == "tool_use"
]

continuation = client.messages.create(
    model="claude-sonnet-5-6",
    max_tokens=16000,
    thinking={"type": "adaptive", "display": "summarized"},
    tools=[stock_tool],
    messages=[
        question,
        {"role": "assistant", "content": response.content},
        {"role": "user", "content": tool_results},
    ],
)
```

Check your work against three points:

1. Every `tool_use` block gets one `tool_result`, linked through `tool_use_id` and `block.id`. The fixed string stands in for real tool output.
2. The second call repeats `model`, `max_tokens`, `thinking` and `tools`.
3. The `messages` list holds the original question, the untouched assistant content and the tool results in a `user` message, in that order.

A longer agent repeats this round trip. Interleaved thinking is the name for Claude thinking between those tool calls, reasoning about each result before its next step.